The Agility CMS MCP server, a connector listed in the Claude marketplace, gives AI assistants tools for content items and pages. The content item tools include `get_content_item`, `get_content_items`, `delete_content_item` and `manage_content_workflow`. The page tools include `delete_page`, `reorder_page_modules` and `manage_page_workflow`. Its listing warns that destructive actions are gated, and that deletes require typing DELETE.